**A ported client whose sessions stall on Amazon Bedrock**

A Claude Managed Agents client moved from the Claude API to the Amazon Bedrock beta may see a session stop at a built-in tool call and stay there. Such a client might never have needed to answer confirmation requests for those tools. On Amazon Bedrock a call can wait for approval, and the session holds until the client responds or interrupts it. The gap traces to the agent toolset's default on the Claude API, where its calls proceed without waiting.